# Troubleshooting: unexpected underlines in Claude Code spell checking

These entries apply to Claude Code's prompt spell checking, which is off by default and is turned on with the `spellcheck` setting.

**A correct word, such as a product name, keeps getting underlined.** Claude Code has no word list of its own. A word is misspelled when the checker (aspell, hunspell, or ispell) says so. Add the word to that checker's personal dictionary, following the checker's own documentation.

**The word is in the personal dictionary and is still underlined.** Claude Code picks up the new word after a restart, so exit and start it again.

**A typo inside an identifier or a path gets no underline.** Text that looks like code is skipped on purpose. That covers commands such as `/help`, `@` mentions, URLs, file paths, flags such as `--verbose`, and anything in backticks. It also covers words that contain digits, underscores, or a capital letter after the first character.

**Text in some languages is never marked.** Claude Code skips Chinese, Japanese, Korean, Thai, Lao, Khmer, and Myanmar text.

**Underlines are absent in certain modes.** Nothing is checked while the input box is in shell mode, in `Ctrl+R` history search, or in voice dictation. Screen reader mode has no spell checking at all.

**A misspelling in a reply or a file goes unmarked.** The feature reads only the text in the input box. It never checks Claude's replies or your files.

**Nothing is underlined anywhere.** Claude Code underlines nothing when it can't keep a checker running. Start with `claude --debug` with spell checking on, type a word, and read the `[spellcheck]` lines in `~/.claude/debug/<session-id>.txt`.